**Picking up next week where a lesson stopped**

A tutoring app wants Claude to note which chapter a learner finished and to look it up when a new conversation begins. Information kept in files under the developer's control, saved in one conversation and retrieved in another, is the purpose of the Claude API's memory tool. The app's code runs every store and retrieve call, since memory is a client tool with a schema published by Anthropic.